**Getting a 403 from Claude Tag's Get Bundle Credential endpoint. Which error codes can be behind it?**

Four specific codes are documented for `GET /v1/organizations/claude_tag/bundles/{bundle_id}/credentials/{credential_id}`, the call in the Claude API's beta Claude Tag organization API that fetches one credential of a Bundle. All four use HTTP status 403:

- `api_key_scope_missing`
- `claude_tag_writes_not_enabled`
- `compliance_configuration_restricted`
- `organization_level_scoped_api_key_required`

To see which one you received, check `error.details.error_code` in the response body. `claude_tag_writes_not_enabled` is on the list even though this is a GET request, so include it when you handle these codes. Besides these four, the endpoint can return the Claude API's general HTTP errors.